A brewery's finance lead wants a report that pairs what each employee spent on Claude Enterprise this quarter with the ceiling that applies to them. The developer is unsure which call provides which half.

Two endpoints split the work. The cost endpoint of the Usage and Cost Analytics API reports the organization's spend across a date range and can group it by member, so it shows who is spending what. `GET /v1/organizations/spend_limits/effective`, part of the Spend Limits API, returns the cap that applies to a given member.

Order matters in a combined workflow: query cost first to choose the members worth examining, then read the effective limit for each of them. The Enterprise Admin API key needs `read:analytics` for the first call and `read:spend_limits` for the second. The Spend Limits API is not available to Claude Platform (Claude Console) organizations.